**Decision guide: the Claude Code routine fire endpoint compared with the Claude Platform APIs**

The routine fire endpoint starts a run of a routine. A routine is a Claude Code on the web configuration made of a prompt, one or more repositories, and connectors, and it runs unattended. The endpoint belongs to the Claude Code product surface, and these questions show whether it fits a project.

*What should start the work?* Routines can also run on a schedule or in response to GitHub events. The HTTP call suits alerting systems, CI pipelines, and internal tools that must launch a Claude Code session from code.

*Does the caller need the output in the response?* The request returns as soon as the session has been created. It neither streams the session's output nor waits for the run to finish.

*Which credential will the caller hold?* The endpoint takes `Authorization: Bearer <token>` with a per-routine token prefixed `sk-ant-oat01-`, created in the Claude Code web UI. That token covers a single routine and has no read access. Claude Platform credentials, meaning an access token or Developer API key, are scoped to a workspace or organization and are not how this endpoint authenticates.

*What else differs?*

| Aspect | Routine fire endpoint | Claude Platform APIs |
| --- | --- | --- |
| SDKs | None | All client SDKs |
| Billing | Claude Code subscription usage on claude.ai | Claude Platform usage |
| Paths | `/v1/claude_code/...` | `/v1/...` |
| Stability | Experimental | Stable or standard beta |

The endpoint requires a Pro, Max, Ultra, Team, or Enterprise claude.ai account with Claude Code on the web enabled.